**Stuck on EFS access. Portal card says View. Next move?**

**View** on the Verification Portal's **Enterprise Frontier Safeguards** card means your company has already applied. Open the application's page and look for **Finish setup**: clicking it takes you to the terms. If that button isn't shown, wait for the decision on the application. Escalate in two situations: you can't open the portal at all, or none of the usual cases explains why you lack access. Then ask your Anthropic account team or contact support at https://support.claude.com/en/articles/9015913-how-to-get-support. This is the flow for Enterprise Frontier Safeguards on Claude Platform on AWS, which is in beta.